Every script in a seed catalog company's Python codebase already talks to AWS through Boto3, AWS's SDK for Python. The developer adding Claude-written planting tips wonders whether reaching Claude on Amazon Bedrock forces a second client library into the project.

It doesn't. Anthropic's client SDKs support Bedrock, and an AWS SDK such as `boto3` can be used directly as well, so either route is valid. Staying with Boto3 takes this install:

```bash
pip install "boto3>=1.28.59"
```

Whichever library she picks, a call to Claude through Bedrock differs slightly from a call made straight to the Claude API. With Boto3's route to `InvokeModel` on the `bedrock-runtime` endpoint, she sets `anthropic_version` in the request body herself. With an Anthropic SDK and a Claude model numbered 4.6 or lower, she needs a release from before API version `2026-10-21`, because those models don't support that version on Bedrock.